A person who delegates a task may still want to watch it and change course. Anthropic addresses this by having Claude display every step as it works: which files were opened, which tools were used and what choices were made. The person can follow that record from any location and redirect Claude if needed. They specify only the desired result, while Claude opens browsers for web work and controls the screen only when necessary. This is how Claude Cowork operates.